An insurance software team has a poller that mirrors Claude organization events into its own database. After a weekend outage, the poller restarts, and the developer can't tell when it has finished the backlog. Her workaround compares the latest event time with the server clock, which fails during quiet hours.

The Compliance API's Activity Feed signals this through pagination. The feed returns activities newest first, and a cursor (a saved activity ID) marks her position. The catch-up loop works like this:

1. Request a page with `before_id` set to the cursor, which walks forward toward newer activity.
2. Keep walking pages forward by `before_id` until a response has `has_more` equal to `false`.
3. Take that final response's `first_id` as the new cursor.

At step 3 the poller has reached the present. New events become queryable within 1 minute of occurring.